`waitForSDK(timeout = 10000)` is a helper in the Zoom plugin's troubleshooting guide for code that runs before the Zoom Video SDK script has loaded. It resolves at once if `WebVideoSDK` exists, otherwise polls every 100 ms, and rejects with "SDK failed to load" once the timeout passes.

```javascript
function waitForSDK(timeout = 10000) {
  return new Promise((resolve, reject) => {
    if (typeof WebVideoSDK !== 'undefined') {
      resolve();
      return;
    }
    const start = Date.now();
    const check = setInterval(() => {
      if (typeof WebVideoSDK !== 'undefined') {
        clearInterval(check);
        resolve();
      } else if (Date.now() - start > timeout) {
        clearInterval(check);
        reject(new Error('SDK failed to load'));
      }
    }, 100);
  });
}

await waitForSDK();
const ZoomVideo = WebVideoSDK.default;
```